Detailed frameworks for gathering requirements, analyzing scalability and evaluating trade-offs are kept in a skill called `system-design`. The direction to look there comes from `/architecture`, the skill for writing Architecture Decision Records (ADRs) and assessing designs in the Engineering plugin of Anthropic's GitHub repository anthropics/knowledge-work-plugins. The two are separate skills, and `/architecture` names `system-design` as the place to see for those three topics.